Bidders on a live auction site write in while the clock is running, so every second of sorting matters. The site's developer has chained three classification calls on the Claude API: one picks a department, the next picks a team and the last picks a queue.

This design is a hierarchical, or cascading, classifier. Each ticket passes through multiple classifiers, and that can increase latency. Anthropic recommends implementing the approach with Haiku, the fastest model. In the Python SDK, one constant can set the model for every level:

```python
import anthropic

client = anthropic.Anthropic()
DEFAULT_MODEL = "claude-haiku-5-5"

def classify(classification_prompt):
    return client.messages.create(
        model=DEFAULT_MODEL,
        max_tokens=2048,
        output_config={"effort": "low"},
        messages=[{"role": "user", "content": classification_prompt}],
    )
```

Each level of the auction site's cascade calls `classify()` with its own prompt.